**Q: New to this. Moving a chat from an older Claude model to a newer one versus the other way around: is there any practical difference?**

Yes, in whether the earlier reasoning gets used. As of 2026-09-03, the Claude API request succeeds in either direction, but the replayed `thinking` blocks are treated differently.

On an upgrade, say from Claude Opus 5 to Claude Fable 5.1, the older model's blocks are kept, fed to the model and counted in input tokens. On a downgrade from Claude Fable 5.1 to Claude Opus 5 or Claude Fable 5, the older model cannot read the blocks, so the API omits them from that call and does not bill the dropped tokens. Your `messages` array is never edited, so the blocks remain in your history.